A test set of 68 examples is enough to explore ideas, but a Claude-based classifier heading to production should be evaluated on hundreds or thousands. It also calls for A/B tests between prompt wordings, side-by-side runs on different Claude models (Haiku vs Sonnet, for example), checks that catch an accuracy drop after a prompt edit, and a versioned record of how prompts perform as the system evolves. The Claude Cookbook's "Classification with Claude" guide lists these as reasons to move beyond Jupyter notebooks, which it considers best suited to quick iteration.